While writing a small internal dashboard, a freelance developer wonders whether she must build paging logic just to show one workspace's limits, or whether a single request will bring back everything.

With the Claude API's List Workspace Rate Limits endpoint (`GET /v1/organizations/workspaces/{workspace_id}/rate_limits`, in beta), the choice is hers. The optional `limit` query parameter caps the number of items per page and accepts values from `1` to `1000`. Leaving it out does not apply some default page size: every matching entry arrives in a single page, and the response's `next_page` cursor is `null`.

For her dashboard the simplest request therefore has no `limit` at all:

```bash
curl https://api.anthropic.com/v1/organizations/workspaces/$WORKSPACE_ID/rate_limits \
    -H 'anthropic-version: 2026-10-21' \
    -H "Authorization: Bearer $ANTHROPIC_API_KEY"
```

If she later sets `limit` and it cuts the result short, she has to follow `next_page` to get the remaining entries.